# On-call runbook: Resumable Messages failures

This runbook covers services that call the Claude API with the Resumable Messages beta. A resuming request is one that carries a resumption token to pick up an unfinished turn.

**Step 1. Identify which request of the turn failed.** If the connection dropped during the first request, nothing can be resumed, because the token is delivered only when a response ends. Use the error recovery steps for streaming messages.

**Step 2. Resend transient failures.** For a resuming request, a 429, any 5xx, a stream `error` event, or a response that never shows up all call for the same action: send the request again with the same token. A 529 carrying `resumption_token_check_unavailable` belongs in this group. Expect a charge for each retry that the API serves, fresh output each time, and possible repeat runs of server tools. Clear the failed stream's new output from the display.

**Step 3. Read the code on a 400.** The API doesn't restart a turn that it can't resume. It returns `invalid_request_error`, with a `resumption_` code in `error.details.error_code`. For `resumption_token_invalid`, the token is either malformed or not one issued by Anthropic, so check whether anything altered the value and send it unchanged. A `thread_` code follows the thread error fixes.

**Step 4. Handle a message thread with no usable token.** If you're only adding a `user` message, you can do that on the thread. Otherwise, put the full conversation in a new create request. Do the same when the added `user` message comes back with `thread_not_found`.